"Save money on Software + AI contracts" is the tagline of a plugin listing in the Claude marketplace, and the listing belongs to Tropic. Someone looking for it on claude.com finds it in the marketplace's plugins area. To bring Tropic into Claude from that page, the user selects the option labeled "Add to Claude", which opens in a new tab.